If your own sandbox image will run on Kubernetes for a self-hosted Claude Managed Agents server, the standard packages (ripgrep, `jq`, `curl`, and Git 2.38 or later) aren't enough. The startup checks that the sandbox performs there rely on one more tool, and it must handle IPv6 and accept both `-z` and `-w`. Install an `nc` that meets those three conditions.